A volunteer reviewing an `ant` CLI pull request has three small complaints ready. An error message might carry control characters, one test doesn't run in parallel with the others, and the changelog contains a terse housekeeping line.

`REVIEW.md` in anthropics/anthropic-cli lists all three among the things not to report, each under a specific condition. Control characters in a returned error are left alone because `cmd/ant/main.go` escapes them when it prints the error. A missing `t.Parallel()` is not reported in a test that uses `t.Setenv` or the package-level `Command`. A `bump go sdk` line under Chores in `CHANGELOG.md` is also not reported.

She confirms that the error is returned and not printed on the spot, that the test calls `t.Setenv`, and that the changelog line sits under Chores. Then she deletes the three comments.